**Four patch checks compared**

Model-generated security patches go wrong in different ways, and Anthropic's guide "Using LLMs to secure source code" (May 27, 2026), written about work with Claude Opus, pairs several kinds of failure with a check. The checks form a ladder that starts with the cheapest. A PoC (proof of concept) is a demonstration that a vulnerability can be exploited, and a discovery agent is a model agent that searches code for vulnerabilities.

| Rung | What must happen | What it catches |
|---|---|---|
| 1. Build | The patch compiles and the new tests pass | (no failure type named) |
| 2. Try to reproduce | The original PoC stops working | Ineffective patches |
| 3. Check for regressions | The original test suite still passes | Broken or over-restrictive patches |
| 4. Re-attack | A fresh discovery agent runs an adversarial check | Incomplete patches |

Two reports in the guide show why the middle rungs matter. One pentester got a mix of good and bad generated patches until the harness instructed the model to re-run the proof of concept against the patched code. Patch quality jumped once the model had that feedback, and human review took less time. Another team named over-restriction as its most common patch failure: "The recommended patches tend to be as restrictive as possible, to the point that they would break connections with other services."

Passing all four rungs does not remove the person. The model can write the patch, but a human still needs to own it, since generated patches can treat the symptom instead of the root cause, block legitimate input, or remove access to a dependent service. Validation is meant to lighten review so that developers can concentrate on nuances the model might be unaware of, such as incoming changes and code style.